Inbox and account management from Claude has its own tools in one marketplace plugin for Gmail and Outlook. Threads are handled by `update_thread` and `trash_thread`, while `mark_spam` and `unsubscribe` sit beside them in the tool list. Two more, `update_personalization` and `list_accounts`, round out the group. The plugin that lists all six is Superhuman Mail.